**`tool_use_id` on a Managed Agents tool confirmation**

`tool_use_id` is the field of a `user.tool_confirmation` event that says which tool call is being approved or denied in a Managed Agents session (beta, Claude API). It holds the id of an `agent.tool_use`, `agent.mcp_tool_use` or `agent.custom_tool_use` event, and that event has `evaluated_permission` set to `ask`. The same id can also be listed in the `stop_reason.event_ids` field of a `session.status_idle` event, but that idle event can come much later, or never.